**Steps 5 and 6 of AI use case triage: handing off and recording**

The ai-governance-legal plugin, in Anthropic's claude-for-legal repository, includes a skill called use-case-triage. It classifies a proposed AI use as approved, conditional or not approved by checking it against the use case registry, which records what the company has already decided. Two steps follow the classification.

Step 5 covers cross-plugin handoffs, meaning pointers to other legal plugins whose work may also be needed. One handoff concerns privacy. When the use case involves personal data, such as employee data, customer data or behavioral data, Claude is told to flag that a PIA (privacy impact assessment) is likely required in addition to an AI impact assessment. The flag names `/privacy-legal:pia-generation [use case]` as the way to run the PIA in parallel, if that plugin is installed.

The other handoff goes to product counsel and applies when the use case is a new product feature involving AI. Claude suggests looping in product counsel if the use case is part of a product launch, and it points to `/product-legal:launch-review`, again only if the plugin is installed. That review detects the AI component and routes back to ai-governance-legal.

Neither flag is automatic. The skill's wording is: "Only flag handoffs that are actually relevant. Don't append both as boilerplate to every triage."

Step 6 turns to the registry itself. If the triage produced a classification that the registry doesn't yet hold, Claude suggests adding an entry. Two situations trigger this: no match was found at all, or a near-match revealed a gap. The stated aim is that when the same request comes up again, the answer is documented and consistent.